`POST /v1/organizations/providers/google/projects/{project_number}/data_controls` sets the encryption keys or buckets for Claude Models on Google Cloud (Google managed). It is an Admin API sensitive action sent with an `org:admin` access token. A second request sets them for a single user profile, and it differs in both path and scope:

```
POST /v1/user_profiles/{user_profile_id}/providers/google/data_controls
```

That path is outside `/v1/organizations`, and its token needs `user:developer` or `workspace:developer`. A Console Admin API key can send neither request, even with the exception for API keys on.